A customer success manager finishes five client calls in a day and has pages of notes full of complaints and feature wishes. She wants them to reach the product team in a usable form instead of sitting in a document. The Dragonboat plugin for Claude covers this under insights and feedback. Its listing says it can turn calls, meeting notes and other insights into intake, meaning structured items created from that raw material, "with semantic and ontology meaning." The listing describes further steps after that: analyze the intake, prioritize it, and link it to portfolio items. Its sample request is "Create intake from this meeting note and assign to me," which parses notes into structured intake items. Her company needs a Dragonboat account with MCP enabled.